A backend developer has a slow shell command and an agent both working in the foreground of her Claude Code session. She wants to get them out of the way and asks whether each one needs its own shortcut.

A single keystroke handles both. Claude Code 2.1.0 added unified Ctrl+B backgrounding for bash commands and agents. Backgrounding means moving a running task out of the foreground. Since that release, pressing Ctrl+B backgrounds all running foreground tasks simultaneously, whether they are bash commands or agents. She presses Ctrl+B once, and both the shell command and the agent move to the background together. The shortcut acts on every running foreground task at the same moment, so it covers her whole set of tasks in one press.